**Reference table: refusal-fallback sample code by Anthropic SDK language**

Anthropic maintains eight SDK repositories on GitHub for the Claude API, and all eight keep runnable programs in a directory named `examples/`. Those programs are the reference for exact syntax in each language. One topic is unevenly covered: refusal fallback, meaning the handling that takes over when a request is refused.

| Language | Repository under `https://github.com/anthropics/` | Has `examples/` | Refusal-fallback examples |
| --- | --- | --- | --- |
| Python | `anthropic-sdk-python` | Yes | Yes |
| TypeScript | `anthropic-sdk-typescript` | Yes | Yes |
| Java | `anthropic-sdk-java` | Yes | Yes |
| Go | `anthropic-sdk-go` | Yes | Yes |
| Ruby | `anthropic-sdk-ruby` | Yes | Yes |
| C# | `anthropic-sdk-csharp` | Yes | Yes |
| PHP | `anthropic-sdk-php` | Yes | Yes |
| Rust | `anthropic-sdk-rust` | Yes | No |

**Reading the last column.** A "Yes" means the repository's refusal-fallback programs demonstrate three subjects:

- client-side middleware registration
- fallback state
- the server-side `fallbacks` param

**The single "No".** Rust stands alone here. Its repository ships runnable programs on other subjects, but none of the refusal-fallback or `fallbacks` examples.

**Using the table.** For any of the seven languages marked "Yes", find your own row, open that repository's `examples/` directory and take the syntax from there. Translating a neighbor's program, such as rewriting the Go sample as Ruby, is the approach to avoid, since a Ruby program with the exact Ruby syntax already exists.